# Troubleshooting: a Managed Agents memory version can't be redacted

**Applies to:** memory stores in Claude Managed Agents (beta), which persist agent memories across sessions. Code uses the Python SDK.

**Symptom.** You want to redact a memory version, the immutable snapshot written on every change to a memory, but the version holds the memory's present content and can't be redacted.

**Cause.** Redaction acts on history. It wipes a past version's content while leaving the record of who made the change and when, which suits compliance tasks like clearing leaked secrets, removing PII or honoring user deletion requests. The current head of a live memory, meaning the latest version of a memory that still exists, is not eligible.

**Fix.** Turn the head into history, then redact it. Either write a new version of the memory or delete the memory. The code below takes the first route. `client` is an API client, `store` is the store and `mem` is the live memory.

```python
versions = client.beta.memory_stores.memory_versions.list(
    store.id,
    memory_id=mem.id,
)
old_head_id = versions.data[0].id

client.beta.memory_stores.memories.update(
    mem.id,
    memory_store_id=store.id,
    content="Replacement text.",
)

client.beta.memory_stores.memory_versions.redact(
    old_head_id,
    memory_store_id=store.id,
)
```

**Why it works.** The version list is ordered newest first and `memory_id` restricts it to one memory, so index `0` is the head. The update creates a newer version, which makes the captured one historical.

**Check the rest of the history.** Updating or deleting a memory doesn't remove its earlier versions. If older ones hold the same text, loop over the list, where each item shows an `id` and an `operation`, and redact those too.